# Report specification: a weekly plugins-and-requests digest for Claude Enterprise

**Credential.** One Compliance Access Key with `read:compliance_org_data`, which can read the Admin API's Plugins API and Connectors API while the Compliance API is on. The feed part below also needs `read:compliance_activities` or `read:org_audit`.

**Part A: plugins.** From the Plugins API, list the marketplaces and plugins. For each plugin, list its versions, its installation settings and its shares. Retrieving a single plugin, version or marketplace, and downloading a version's files, are also permitted but aren't needed for the digest. Schedule this part against the Admin API's rate limits, since the Compliance API's limits don't govern these calls.

**Part B: new connector requests.** Count `admin_request_created` activities in the Activity Feed whose `request_type` is `enable_connector`. Each marks a member asking for a connector in claude.ai, and the actor is that member. No connector column can be filled from this activity, because it doesn't identify what was requested.

**Part C: who wants what.** Fill the gap from the Connectors API with `GET /v1/organizations/connector_requests` and `GET /v1/organizations/connector_requests/{directory_connector_id}/requesters`, which cover current members. Send `anthropic-beta: ce-connectors-2026-09-16`. Skip this part for organizations with HIPAA readiness enabled, which can't use the beta. Entries that name a member carry a user ID, a name and an email address, so choose explicitly which of the three the digest prints.

**Iteration.** Parts A and C read one organization per call. Loop over the linked organizations and pass each UUID (or `org_`-prefixed ID) as `organization_id`. If the parameter is dropped, a key covering the parent organization reads only the linked organization it was created in. A key with no organization of its own must always pass it, and a key restricted to one organization can't serve a multi-organization digest.